**Q: I'm a Claude Enterprise admin. Our security review is running late, but unified Claude stays off until we opt in, right?**

It's the opposite. Unified Claude, which combines chat and Cowork, turns on by default for your organization if you take no action. Find the default-on date and the cutoff in your general availability email and plan your rollout backward from them. If the security review won't be finished in time, go to Organization settings > Capabilities and select **Keep disabled**.

Unified Claude isn't yet available to organizations that use zero data retention for Claude Code, the HIPAA-ready configuration, or customer-managed encryption keys, so this rollout doesn't apply to them.